`issuer_id` ties an Anthropic federation rule to a federation issuer, identified by an `fdis_...` ID, in Workload Identity Federation for the Claude API. With SPIRE, the open-source SPIFFE implementation, set it to the issuer for the trust domain that owns the SPIFFE IDs the rule matches. Every trust domain has its own signing keys and its own OIDC Discovery Provider, so each one is registered as a separate issuer. A rule matching IDs under `spiffe://prod.example.com/` therefore references the issuer registered for that domain.

```json
{
  "name": "spire-prod",
  "issuer_url": "https://oidc-discovery.prod.example.com",
  "jwks": { "type": "discovery" }
}
```